A solar installer's quoting page sends Claude a roof address, lets it call a shading tool and a pricing tool, and displays one final quote. The Python developer wrote a loop over every turn that does nothing except remember the last message.

The Claude API SDK tool runner (beta) has a shorter path. The runner calls the API, executes the tool functions, returns results to Claude and repeats; its loop ends when Claude stops calling tools. Besides iterating turn by turn, most SDKs offer a one-shot variant, named `runner.until_done()`, `runner.runUntilDone()` or `RunToCompletion()` depending on the SDK. In Python the call is:

```python
runner.until_done()
```

Turn-by-turn iteration is the way to step in along the way, since each iteration yields the assistant message before the tools run. `max_iterations` bounds the whole loop.